**Am I right that the Terraform data source for Anthropic telemetry destinations describes workspace coverage as all, include or exclude, with no fields listed beneath those?**

That's correct. The `anthropic_telemetry_destination` data source in the Anthropic Terraform provider has a read-only `workspaces` attribute that says which of the organization's workspaces the destination covers. Three read-only attributes are nested in it: `all`, `exclude` and `include`. The schema lists no fields under `workspaces.all`, `workspaces.exclude` or `workspaces.include`.

Coverage matters because of how spans are routed. A destination, which is an OTLP/HTTP endpoint for OpenTelemetry data, belongs to an organization, and a workspace's spans go to every enabled destination that covers it.